**Testing Skills for Claude: Levels of Rigor and Where to Begin**

Anthropic's *Complete Guide to Building Skills for Claude* treats testing as something that can be done more or less rigorously, depending on what the author of a skill needs. It names three levels. Manual testing takes place in Claude.ai, where the author runs queries directly and watches how the skill behaves; it needs no setup and allows fast iteration. Scripted testing takes place in Claude Code, where test cases are automated so that the same validation can be repeated each time the skill changes. Programmatic testing uses the skills API to build evaluation suites that run systematically against defined test sets.

The guide advises picking the level that fits the skill's quality requirements and its visibility. A skill that a small team uses internally has different testing needs from one deployed to thousands of enterprise users.

On where to start, Anthropic reports a pattern among the most effective skill creators. They work on one challenging task, iterating until Claude succeeds at it, and then extract the approach that worked into a skill. According to the guide, this method draws on Claude's in-context learning and returns a signal faster than broad testing does. Coverage comes afterward: once a working foundation exists, the author expands to multiple test cases.

Based on early experience, the guide says that effective skills testing typically covers three areas. Triggering tests ask whether the skill loads at the right times. Functional tests ask whether it produces correct outputs. Performance comparison asks whether results improve against a baseline without the skill.